If a self-hosted Claude Managed Agents sandbox on Kubernetes can open a connection to the cluster's API Service address or to the cloud metadata address, it will not run. Passing that check says nothing about other destinations, since the control plane's own endpoint and the operator's remaining ranges go untested; under `egress.mode: publicInternet`, those outside the blocked private ranges belong in the `cma-sandboxes` chart's `egress.clusterCIDRs`. The component making this check at startup is the sandbox's worker container.